Claude Cowork becomes more powerful when it can reach the systems where a person's files and data already live, such as contracts in Google Drive or vendor spend in Brex. Permissions and access stay under that person's control. The feature that links Cowork to those systems is called connectors, and the place to set one up is Customize → Connectors.